**Bucket name, key and roles outlast the detach**

The bucket name, KMS key and IAM roles behind a customer-owned Amazon S3 bucket take on a tie to your organization through use. With Claude's Enterprise Frontier Safeguards (EFS, beta), the trigger is a workspace having used the bucket. From then on, treat all three as tied to that organization, and keep this in mind when you stop using the bucket and delete Anthropic's record of it.